Tomás maintains a note-taking program that runs entirely on users' laptops, with no backend, and has only a download page online. He wants it to connect to Model Context Protocol (MCP) servers he has never heard of.

OAuth Client ID Metadata Documents fit, with one new piece of infrastructure. SEP-991, the MCP proposal created 2025-07-07, notes that the client must host a metadata file behind an HTTPS URL, whereas otherwise it could be purely a desktop application. The burden is expected to be low, since the file is static JSON and most clients already have a webpage. Tomás can publish one on his site, with `client_id` matching the file's URL exactly:

```json
{
  "client_id": "https://app.example.com/oauth/client-metadata.json",
  "client_name": "Example MCP Client",
  "redirect_uris": ["http://127.0.0.1:3000/callback"],
  "token_endpoint_auth_method": "none"
}
```

Servers should display additional warnings for localhost-only clients like his.